**Does `/comps` just start pulling numbers right away? I assumed it goes straight from ticker to spreadsheet.**

It doesn't go straight to the numbers. The `/comps` command in Anthropic's anthropics/financial-services repository, which builds a comparable company analysis, tells Claude to clarify the purpose of the analysis before building it. Three questions are written into the command:

- "What's the key question?" The listed possibilities are valuation, efficiency and growth comparison.
- "Who is the audience?" The command names IC, board and quick reference.
- "Do you have a preferred format or template?"

Peer selection, data gathering and the build itself come after these questions in the command's sequence.